**Letting code output through without updating Claude Code**

Staying on a Claude Code release older than v2.1.328 doesn't mean that output from Claude's JavaScript has to stay blocked. On those releases, a `UserPromptSubmit` hook can receive the output of experimental Code Mode as a prompt and withhold it. The alternative to updating is an edit to the hook itself. Have it read the `source` field in its input and skip blocking whenever that field holds `poll_event`.